While reviewing a pull request for a language-exchange app written in Flutter, a tech lead sees that a teammate has pasted the Zoom keys into the app's code so the phone can produce its own pass for entering a video session. She wants to know where those keys should live.

The zoom-video-sdk-flutter skill, from the Zoom plugin in anthropics/knowledge-work-plugins, addresses this in a core note: "Keep SDK credentials server-side; generate JWT token on backend." The Zoom Video SDK credentials belong on the team's server, and the backend is what creates the JWT token. The teammate's change should move both out of the Flutter client. For the joining step, the skill points to its Session Join Pattern, `examples/session-join-pattern.md`, which it describes as a "tokenized session join flow".